An update to Camille's travel-booking plugin didn't get through its checks. She has the repository open and no idea which part of the code to look at first.

Every scan by Anthropic's directory validates the plugin against the directory's rules and runs a security scan. When a version doesn't pass, the developer portal at claude.ai/directory/manage lists the rules it breaks. For a failed security scan, the portal also shows the category of the finding, such as **Sends data to an undisclosed destination**. The category appears only when the scan recorded one, so a failed security scan may come without it.

Camille opens the plugin from **Submissions** and reads the result. A category like that example would point her to the places where the plugin sends data out. Anthropic's guidance under "Prepare for the security scan" describes what the scan looks for.